Wei wants Claude skills ranked by how many different people use them. Sorting worked until he added a per-product breakdown, and then he got a 400. On the Claude API's beta Get Skill Usage endpoint (Claude Enterprise plan, `read:analytics` scope), `order_by` chooses the sort field: `skill_name` (the default), `attributed_list_price`, `distinct_user_count`, `estimated_overage_spend` or `invocation_count`. An unsupported value returns 400.

```
GET /v1/organizations/analytics/skills?date=2026-03-17&order_by=distinct_user_count
```

His error has another cause. Sending `order_by`, or the sort direction `order` without `order_by`, returns 400 if the request also has `group_by[]` or a `filter[]` entry on `product`, `rbac_group_id` or `user_id`. For the per-product view, Wei drops both sort parameters and sorts the returned rows in his own code.